**Telling an ordinary MCP result from an interim one**

A Model Context Protocol (MCP) client has to know whether a result is an ordinary one or an interim step of a multi round-trip request, where the server still needs information. The value `"complete"` marks the first case and `"input_required"` marks the second. If an earlier-protocol server sends neither because it leaves the field out, the client MUST assume `"complete"`. The field holding these values is `resultType`, which became mandatory for every result in specification revision 2026-07-28 through SEP-2322.